Do events sent at session creation follow a separate set of content rules in Claude Managed Agents (beta)? They do not. A message seeded at creation must satisfy the per-event rules of the send events endpoint, and it is handled exactly as if posted there right after the session came into being. The server assigns each event's ID and validates and stores the events in the order listed, ahead of returning the create response. This is how `initial_events` behaves.